**I only set `agent_identity.token_lifetime` on our self-hosted Claude Managed Agents server. Surely that does nothing until I enable agent tokens somewhere?**

It does something right away. On a self-hosted Claude Managed Agents server, any `agent_identity.*` setting switches on agent identity, the feature that issues signed agent tokens. A token lifetime alone counts.

Once the feature is on, the server needs two more things. The first is `agent_identity.issuer` (environment variable `CMA_AGENT_IDENTITY__ISSUER`), an `https://` URL that goes into each agent token's `iss` claim. It has no default. The second is a location for the signing key, and you must pick exactly one of three: `key_file`, `key_secret`, or `kms_key`. Either complete that configuration, or remove the lifetime setting if you don't want agent tokens yet.